**My MCP server sees header values like `=?base64?...?=`. I assumed HTTP is relaxed about case, so should I accept `=?BASE64?` too, and can I compare the raw header to the body?**

Both assumptions are wrong for MCP Streamable HTTP (protocol version 2026-07-28). The prefix `=?base64?` and the suffix `?=` signal that the text between them is Base64-encoded. These markers are case-sensitive and MUST appear in lowercase, exactly as written.

A raw comparison won't work either. Your server MUST decode an encoded `Mcp-Name` header (the tool name, prompt name or resource URI) or `Mcp-Param-{Name}` header (a mirrored tool parameter) before checking it against the request body value. The decoding duty extends to intermediaries: any server or intermediary that needs to inspect these values MUST decode them.